The TRES Finance plugin is a Claude Code plugin kept in the `tres-finance-plugin` folder of the GitHub repository anthropics/claude-plugins-community. Its README describes it as the official TRES Finance plugin for Claude Code and names three areas that it covers: blockchain accounting workflows, ledger management and transaction analysis. The plugin's `skills/` directory holds individual skills, among them `tres-export-3rd-party-contacts`, which exports unidentified counterparties to XLSX.